Plugins in Claude Code are bundles that can contain LSPs (available for every major language), MCPs, skills, agents, and custom hooks. Run `/plugin` to get started, and install from the official Anthropic plugin marketplace. Community plugins are not reviewed or sanctioned by Anthropic, so check with your administrator before installing third-party plugins in a managed environment.